Serialization, running actions strictly one after another, is what a Claude API agent's harness must apply to everything that goes through bash. The harness is the developer's code that handles Claude's tool calls, and bash gives it only an opaque command string. From that string it cannot distinguish a parallel-safe `grep` from a parallel-unsafe `git push`. Dedicated read-only tools avoid the limit because they can be marked parallel-safe.